Between adding a Google Cloud KMS key to Claude Platform and attaching it to a workspace, there is a step that tests the key. Because attaching a customer-managed encryption key (CMEK) can't be undone, look for **Connected**, which signals a pass, before you continue. **Connection failed** signals that the test didn't pass and the setup needs troubleshooting. You start the test from the **Encryption keys** list in the Claude Console, using the **Verify** control on the key's row.